A museum archivist starts a large document job on the wrong batch of scans. He wants to stop it, then clear out the leftover runs and the mistaken files.

The Extend plugin for Claude, a document tool in the Claude marketplace, includes tools for both steps. Four cancel a run: `cancel_classify_run`, `cancel_extract_run`, `cancel_split_run` and `cancel_workflow_run`. Six delete a run: `delete_classify_run`, `delete_edit_run`, `delete_extract_run`, `delete_parse_run`, `delete_split_run` and `delete_workflow_run`. A seventh deletion tool, `delete_file`, removes a file. The tool names indicate the type of run each handles, so if his job was an extraction, the relevant ones are `cancel_extract_run` and `delete_extract_run`, with `delete_file` for the scans.